An engineering manager must write acceptance criteria for an AI model that will handle long, consequential jobs, and she wants a tested list to learn from. At Thomson Reuters, CTO Joel Hron's team has settled on four things a model has to do before the company trusts it, as reported in Anthropic's July 8, 2026 article. First, as part of CoCounsel Legal, the company's legal AI platform, it must check its own citations before presenting findings to a human for final review and verification. Second, it must hold steady across long chains of tool calls, with good context management, so an agent finishes real work instead of stalling halfway. Third, it must bring a human into developing the work product instead of one-shotting an answer. Fourth, it must free up time for work the team lacked the bandwidth to tackle before.